**Q: Our legacy code does run on my machine. What extra checking does `modernize-transform` set up in that case, and where do the files go?**

When the legacy code can run locally, the code-modernization plugin's `modernize-transform` command also has Claude run the old and new systems on the same inputs. With `$system` standing for the name of the legacy system, the files are laid out like this:

```
analysis/$system/equivalence/legacy/
analysis/$system/equivalence/new/
analysis/$system/equivalence/cases.json
```

The old system's outputs go under `legacy/` and the new system's under `new/`. The file `cases.json` lists the output pairs, with paths relative to the `equivalence` folder. Its schema is given at the top of the plugin's `scripts/compare.py`, the script that then compares the pairs.